**I'm new to this. I updated a page on my site, but Claude still seems to be reading the old text when it fetches the URL. Is there a way to force a fresh copy?**

The Claude API's web fetch tool caches results, so what it returns may lag behind the live page. The `use_cache` parameter decides whether cached content may be served. Its default is `true`; set it to `false` to skip the cache and retrieve fresh content:

```json
{
  "tools": [
    {
      "type": "web_fetch_20260309",
      "name": "web_fetch",
      "use_cache": false
    }
  ]
}
```

Check your tool version, because `use_cache` needs `web_fetch_20260309` or later, which includes `web_fetch_20260318`. Microsoft Foundry deployments hosted on Azure offer only `web_fetch_20250910`, so cache bypass isn't available there.